**Q: A subagent in Claude Code once froze on me with no message at all, and I also never knew how to stop a `/loop` from waking up again. Were these fixed?**

Both were handled in Claude Code 2.1.113. A subagent that stalls mid-stream fails with a clear error after 10 minutes, instead of hanging silently as yours did.

For `/loop`, the release made the Esc key cancel pending wakeups, so pressing it stops the ones still waiting to fire. Wakeups were also labeled for clarity: each one displays as "Claude resuming /loop wakeup". If you see that text in a session, it marks a `/loop` wakeup taking place.